**Q: Another team hands us JSON schemas with rules like `minimum` in them. I'd hate to delete those by hand and lose the intent before calling Claude from Python. Any helper?**

The Python `anthropic` package includes `transform_schema()` for this. Structured outputs make Claude's response follow a JSON schema, but the Claude API doesn't support every constraint, and `minimum` is one it doesn't. The function moves unsupported constraints into the descriptions of the fields they applied to.

```python
from anthropic import transform_schema

raw_schema = {
    "type": "object",
    "properties": {"seats": {"type": "integer", "minimum": 1}},
    "required": ["seats"],
    "additionalProperties": False,
}
schema = transform_schema(raw_schema)
```

Run it before you send the request. You can edit the returned schema if something needs adjusting, then pass it as `schema` in `output_config.format` with `type` set to `"json_schema"`.